**Is it fine to pool the timings from our in-app assistant and our nightly summarization run? Both call the Claude API from the same repo, and one spreadsheet would be simpler.**

Split them. An assistant that people use interactively and a job that runs overnight are different kinds of traffic, and a figure averaged across both is misleading.

The separation applies at three stages. Give each path its own latency profile, rank the candidate changes for each path on its own list, and report each path's results individually. Streaming shows why this matters: it is worth considering for the assistant if users watch replies arrive, and not for the unattended job. A codebase with only one kind of traffic has nothing to split.